**Computer use vs. browser use in the Claude API: aren't those two names for the same tool?**

They're separate tools, and the difference is what Claude works on.

* The **computer use tool** controls desktop computer environments with the Messages API.
* The **browser use tool** lets Claude move between webpages, read them, and interact with them. It does this in a browser that you, the developer, run.

Match the tool to the job. For a task carried out in a desktop environment, such as operating a desktop application, look at computer use. For a task that happens on webpages, such as opening a product page and reading its details, look at browser use, and plan on running the browser yourself.